**Classifying a test failure on migrated code**

To learn whether a failing test was caused by a migration, run the same test against the original code first. A failure there as well marks the problem as inherited: "old-fails-too = inherited, not yours." This check is possible because the old code is kept runnable until behavior matching finishes. Shrinking a queue by skipping, deleting or weakening tests is never allowed, and a slow-but-passing test is recorded in a ledger rather than a commit. The CLAUDE.md of Anthropic's Claude Code Migration Kit sums this up as "The old code is the spec."